**Where the schema stops: scope in Claude's structured outputs**

A schema sent to the Claude API governs one part of an exchange. JSON outputs, configured through `output_config.format`, constrain only Claude's direct output, the answer addressed to the caller. Three things sit outside that boundary: Claude's thinking, the tool calls Claude makes, and the tool results. A supported model such as `claude-opus-5-6` can therefore think freely about a problem and still deliver a final response that follows the schema.

Because tool calls are outside the response schema, a second feature handles them. Strict tool use is switched on by setting `strict: true` on a tool, and it guarantees schema validation on tool names and inputs. An application picks between the two by locating its failure. If invalid tool inputs break it, strict tool use is the remedy. If the code needs Claude's response in a particular format, JSON outputs are the remedy. "Structured outputs" is the name for the pair.

Neither feature requires the other. One request may carry only `output_config.format`, another may only mark its tools `strict: true`, and a third may do both.

The two features are independent in a request, yet they run on the same grammar pipeline, so one data retention note describes both. Under Zero Data Retention (ZDR), structured outputs have "qualified" eligibility, and restrictions apply to Covered Models. Prompts and Claude's outputs are not stored. The JSON schema alone is cached, and it remains for up to 24 hours after it was last used.